Hooks and permission rules that must apply inside a Claude Code git worktree belong in the repository root's `.claude/settings.json`, even if you launch from a subdirectory such as `packages/api/`. Once the worktree exists, the session works from the worktree root and takes its project settings from the checked-out copy of that root file. Two settings follow different timing, since they are read from the starting directory before creation: `sparsePaths`, which limits the directories checked out, and `symlinkDirectories`, which links large directories back to the main repository.